**Four leave categories at intake**

FMLA, state leave, USERRA and ADA accommodation are the four options an employment-legal plugin user sees when Claude asks what kind of leave an employee is taking. Choosing state leave means saying which state as well. The wording of the question is:

> Leave type: FMLA / state leave (which state) / USERRA / ADA accommodation

This line appears among the setup questions of the log-leave skill, which records new leaves for deadline tracking and is published in Anthropic's claude-for-legal GitHub repository.